On the train home from a conference, Malik remembers that he signed in to Claude on a hotel business-center computer and never logged out. Going back is not an option.

Claude lets him end that login remotely from the Active sessions list. He opens Settings > Account, scrolls to Active sessions ("Where you're logged in" in the updated Settings layout), and then:

1. Finds the session for the hotel computer.
2. Clicks the three-dot menu (⋮) next to it.
3. Selects "Log out."
4. Confirms in the modal that appears.

The hotel computer is now logged out of his Claude account. One limit applies to any remote termination: it does not log the device out of Claude Code.